A small analytics company lets an agent run database migration scripts from the shell. The team's rule is that an engineer looks at each script run beforehand. Someone proposes that the server's automatic screening could satisfy that rule.

It can't. The `auto` permission policy in Claude Managed Agents (beta) has the server decide whether to allow, deny or ask, and it is not a human checkpoint. When the server allows a call, no person reviews it, and the effects might not be reversible.

For a tool whose calls need human review before running, use `always_ask`, which holds every call for approval. This Python toolset entry keeps `auto` elsewhere:

```python
{
    "type": "agent_toolset_20260401",
    "default_config": {
        "permission_policy": {"type": "auto"},
    },
    "configs": [
        {"name": "bash", "permission_policy": {"type": "always_ask"}},
    ],
}
```

Once the engineer has looked, the client sends a `user.tool_confirmation` event with `result` set to `"allow"` or `"deny"`.